**Aren't "thinking" and "effort" in the Claude app just two names for the same dial?**

They're separate settings, and you can combine them. Thinking lets Claude spend more time breaking down problems, planning solutions and exploring different approaches before it responds. The thinking toggle controls whether Claude works through its reasoning in an expandable section ahead of the answer. The effort level, by contrast, controls how thorough Claude is with every response.

One exception limits the combinations. In the Claude app, thinking can't be turned off for Claude Fable 5.2, Haiku 5.5, Sonnet 5.5, Opus 5.5, Fable 5.1 or Opus 5, so on those models effort is the setting you adjust.